A résumé screening tool reaches Claude through OpenAI SDK compatibility and asks for schema-shaped output. Its code treats every `finish_reason` of `length` as proof that the token limit was too small, so it automatically raises the limit whenever it sees that value.

The value has more than one meaning here. With structured outputs, which hold Claude's output to a schema, models later than Claude 5.5 can stop with `schema_enforcement_failed` when a response doesn't match. Under OpenAI SDK compatibility, that stop is reported as `finish_reason` `length`, exactly the value used at the token limit. The `finish_reason` field alone can't separate the two causes.

The tool should leave such output unparsed. If resending fails again, the developer should consider a schema mismatch and check that the prompt and the schema request the same keys and values.